Approval or consent for an action during an automated Claude Code run cannot come from text stored beforehand. Such text isn't live user input, because the trigger that starts the run vouches only that an authorized session on your account saved it earlier. This applies to the fired prompt of a Claude Code cloud scheduled task, a research preview feature once called a routine. The session still takes that prompt as the job to perform, not as untrusted mid-conversation content, while anything it fetches along the way is handled as usual.